Two developers on a Claude-powered appliance-repair helper disagree about their tests. They plan to tune the prompt over many rounds, and their scores are too jumpy to steer by. One wants to collect more repair questions, while the other says good questions are scarce and suggests rerunning the ones they have.

Either plan can work. For an eval used in hill-climbing, meaning repeated tuning against a graded input set, the `/claude-api build-eval` workflow describes two routes to the same resolution. The first is fifty-plus inputs with a random held-out slice, a randomly chosen portion of cases set aside from the rest. The second is fewer inputs with more reps, or repeated runs per case. A pass rate's noise floor is roughly `1/sqrt(n·reps)`, so 50 cases × 2 reps and 25 cases × 4 reps both land near ±10 points.